**Using `/fast` on cloud and self-hosted runners**

A developer working on a cloud or self-hosted runner can type the following command in the session, or rely on the host's own fast-mode setting:

```
/fast
```

Organization permission is the condition, since the setting or command applies only where the organization allows it. Release 2.1.271 of Claude Code introduced this as fast mode support for Claude Code Remote sessions.